**Q: Did the agents in the Claude Cookbook "Tool evaluation" sample only ask for better docs, or did they want the calculator itself changed?**

They asked for both. Beyond documentation, agent feedback in the sample report (September 2025; the recipe's Python agent loop sets the model to `claude-sonnet-4-6`) suggested functional improvements to the example calculator tool. One was support for common functions such as `round()`, `sqrt()`, `sin()` and `cos()`, along with the `math` module. Another was accepting multiple syntax styles for common operations like exponentiation, since the tool took only Python-style `**` and gave an error on `^`. These were suggestions in the report's Feedback text, and the calculator as evaluated did not have those features.